**I assume the user object in Claude's Analytics API only gives an opaque ID and I'd need to look up emails separately. True?**

No, the email address is part of the object. In the Claude API's organization Analytics endpoints, `AnalyticsUser` represents a user in the organization and has three fields:

- `type` is the object type and is always `"user"`.
- `id` is a string holding the tagged user identifier, in a form such as `user_...`.
- `email_address` is a string holding the user's email address.

An `AnalyticsUser` therefore identifies the person in two ways at once, by tagged id and by email address.